**`ant --debug` prints a different auth line**

*My script pipes the key to `--api-key-stdin` and greps the debug log for `X-Api-Key: <REDACTED>`. No match anymore. Why?*

The `ant` CLI 2.0.0, which uses Claude API version `2026-10-21`, sends the API key as a bearer token. That holds for a key piped to `--api-key-stdin` and equally for one in `ANTHROPIC_API_KEY`. The request log that `--debug` produces reflects the new header, so search for `Authorization: Bearer <REDACTED>` instead.

Check where your requests go while you are at it. When `--base-url` or `ANTHROPIC_BASE_URL` directs `ant` to a proxy or gateway that reads `X-Api-Key`, update that proxy or gateway to take the key from `Authorization`.